Turns in Auto mode can fail on older builds of Claude Desktop on 3P with Microsoft Foundry once Claude Code's built-in safety check stops on February 16, 2027. Preventing this takes an update ahead of that date, in a set order. If your organization installs Claude Code on SSH hosts itself, bring those hosts up to date before anything else. Then move every device to Claude Desktop 19.9903.1 or later.